A software company's build job produces `dist/sales-toolkit.zip` on every release, and the sales operations lead wants the job itself to publish it with a short note. The Claude Enterprise Plugins API accepts the archive as a new plugin version, an immutable snapshot from one upload. In the Anthropic Python SDK:

```python
client = anthropic.Anthropic()

with open("dist/sales-toolkit.zip", "rb") as archive:
    version = client.organization.plugins.versions.create(
        "plugin_01Hq3vX8kZcN2mB7pR4tY9wL",
        files=[archive],
        release_notes="Adds the call-prep command.",
    )

print(f"id: {version.id}")
print(f"manifest_version: {version.manifest_version}")
```

The file is opened in binary mode and passed inside the `files` list. The `release_notes` text appears in claude.ai's version history. The target must be an organization-owned plugin in a `manual` marketplace, the manifest's `name` must equal the plugin's `name`, and the Enterprise Admin API key needs the `write:plugins` scope. The call returns the new version.